**Building an Azure AD token provider for Claude on Foundry**

Azure AD (Microsoft Entra) authentication for Foundry in the Anthropic Python SDK needs a token provider, the object that `AnthropicFoundry` accepts instead of an API key. Two inputs go into making it. One is a credential, created with `DefaultAzureCredential()`, and the other is the value `https://ai.azure.com/.default`. The function that combines them is `get_bearer_token_provider`, and both it and the credential class come from `azure.identity`.

```python
from anthropic import AnthropicFoundry
from azure.identity import DefaultAzureCredential, get_bearer_token_provider

token_provider = get_bearer_token_provider(DefaultAzureCredential(), "https://ai.azure.com/.default")
client = AnthropicFoundry(azure_ad_token_provider=token_provider, resource="my-resource")
```